**Q: Just wrote a prompt for my MCP server. How can I try it out?**

Use the MCP Inspector to test it. In MCP (Model Context Protocol), a prompt is a pre-built set of messages that your server returns to clients on request, and the Inspector has a tab for them. The steps are:

1. Open the Prompts tab in the MCP Inspector.
2. Select the prompt you want to test.
3. Provide any parameters the prompt requires.

For example, with a prompt named `format` that takes a `doc_id` parameter, you would pick `format` and enter a document id. The Inspector then displays the messages that would be sent to Claude, so you can refine the wording before users see it.